Traceability across systems is the reason to store the meeting, session, call and engagement IDs of a Zoom integration. A related practice applies when an integration combines several Zoom products: the assumptions behind each use-case should be stated explicitly. Both points are event and state handling checks in the General Skill 5-Minute Preflight Runbook, which ships with the `general` skill of the partner-built Zoom plugin for Claude in the anthropics/knowledge-work-plugins repository.